One team at Tomasz's company runs client engagements and another ships a product, and Anthropic approved their joint offering as both kinds. Tomasz planned to follow whichever rule list seemed closer.

The Anthropic Cyber Defender Program Requirements (version 1.0, effective November 16, 2026), which cover organizations approved through the Cyber Verification Program, do not allow that choice. The Offering Approval identifies the offering type, the Program Models and the Access Tiers, and the company must meet and maintain each requirement that corresponds to them. An offering approved under more than one type follows every applicable part, so Tomasz needs both the Managed Services and the Constrained Offering requirements.

Anthropic may update the requirements under Section 9(b) of the Cyber Defender Partner Addendum, and each version states its effective date. Unless the update notice says otherwise, the prior version keeps applying during any transition period that Section 9(b) provides.